`status` is the field of a Validate External Key response (Claude API, beta organization API) that gives the verdict on the customer's KMS key. It has two possible values. `"success"` means that the encrypt/decrypt roundtrip against the configured key succeeded. `"failure"` means that the roundtrip either failed or timed out, and in that case the `error` field holds the message.